A command-line admin script at a capture-the-flag training company has to print a URL that a corporate client can open to connect its Anthropic organization to the company's platform.

That URL is a Verification Portal enrollment link, created with `POST /v1/user_profiles/{id}/action_urls` on the Claude API. The path carries the ID of the client's user profile, the existing record that identifies this end customer's traffic. The request body sets `action.type` to `enroll_end_user`. With the Python SDK:

```python
client = anthropic.Anthropic()

action_url = client.user_profiles.action_urls.create(
    "uprof_011CZkZCu8hGbp5mYRQgUmz9",
    action={"type": "enroll_end_user"},
)

print(action_url.url)
```

The printed link works for about an hour, and anyone holding it can use it, so it goes only to that client. Claude Platform on AWS uses a different call, `POST /v1/user_profiles/{id}/enrollment_url`, and `action_urls` is not available on Microsoft Foundry.